**I'm typing the Claude API's refusal `category` as a strict enum and throwing on anything else. Also, if it's null, should I check again later?**

Loosen the enum, and don't wait on the null. When a Claude Messages API response has `stop_reason: "refusal"`, its `stop_details` object carries `category` and `explanation`. Branching on `category` is the intended use, but your code should accept values that it doesn't recognize instead of throwing.

A refusal that maps to no named category has `null` in both fields. That `null` is the final value and nothing replaces it afterward, so make both types nullable. As for `explanation`, it's text for display: show it, but never parse it to make decisions.